Last summer's sailing course is finished, and Ingrid no longer needs the conditions widget that Claude for iOS made for her. It pulls from an outside website and reads her location, both of which she permitted by tapping "Allow" in the Claude app. She wants to undo that.

For websites or location, the way to take back a custom Claude widget's access is to delete the widget. This differs from access to a connected app or to Claude, which has a switch under "Permissions" when the widget is opened in Artifacts.

Ingrid has one more option for location alone: turning off location for Claude in iOS Settings stops new location readings. To end the website access, she deletes the widget. Custom widgets are in beta on the Pro, Max, and Ultra plans.